A site reliability engineer has compiled her own copy of the Anthropic Terraform provider and told Terraform where to find it. She did this with `dev_overrides`, the block in `~/.terraformrc` that points Terraform straight at a repository checkout. Now she is in a test configuration's folder, about to type her usual first command out of habit.

For a local build, that habit does not apply. The provider's CONTRIBUTING.md says to skip `terraform init` and to run `plan` or `apply` directly.

One condition adds a step. A configuration that uses modules needs `terraform get` first. Her test configuration does pull in a module, so she runs `terraform get` and then goes straight to `plan`. For a configuration without modules, she would start with `plan` or `apply`.